A platform engineer has a small working agent in her Claude Code plugin and is about to expand it for everyday use by her team. She wants a target size and a list of what to add.

Plugin-dev's system prompt design guide describes a standard agent as having a system prompt of about 1,000-2,000 words. At that size the prompt holds a detailed role and expertise, 5-8 responsibilities, 8-12 process steps, quality standards, an output format and 3-5 edge cases, which are unusual situations with a stated way of handling each.

Compared with the guide's minimum viable agent of about 500 words, which has 3 responsibilities and a 5-step process, the standard agent adds quality standards and edge cases and lengthens both lists. She grows her responsibilities to six, her steps to ten, and writes four edge cases.